**We just got access to Claude Fable 5. I planned to rerun the small tickets we used for evaluating earlier models. Is that a sensible first test?**

Go harder than that. With Claude Fable 5, begin at the top of your difficulty range: choose a task tougher than anything you would have handed to prior models. Then let Claude Fable 5 own the whole job by having it scope the work, ask you clarifying questions, and carry it out.

Small tickets will probably go fine, since Claude Fable 5 also performs reliably on straightforward tasks. Testing only on simpler workloads, however, tends to undersell its capability range. It is particularly effective at end-to-end work that would take a person hours, days, or weeks.